Keeping pre-configured agents on hand is not the only way to serve varied requests. A system could instead examine what a request needs, create agents with exactly those capabilities, and release the resources afterward, which helps with resource optimization and task-specific performance. Anthropic's guide "Building Effective AI Agents" names three significant open problems with doing so: the complexity of managing context, the risk of emergent behavior, and the overhead cost of creating agents dynamically. Because those challenges remain, the guide tells organizations to treat this pattern, called dynamic agent generation, as experimental.